Advisor availability on Claude Platform on AWS is the same for the Messages API and for Claude Managed Agents: both are in beta, with one shared list of 15 models. An advisor is a higher-intelligence model that a faster executor model consults mid-generation for strategic guidance. The list:

- Haiku: Claude Haiku 4.5, Claude Haiku 5.5
- Sonnet: Claude Sonnet 4.6, 5, 5.5, 5.6
- Opus: Claude Opus 4.6, 4.7, 4.8, 5, 5.5, 5.6
- Fable: Claude Fable 5, 5.1, 5.2

Being on the list doesn't make any two models compatible, because the executor and advisor must still form a valid pair.